# Decision guide: which Zoom REST API failure is this?

The partner-built Zoom plugin in Anthropic's knowledge-work-plugins repository has a REST API preflight runbook with a fast decision tree. This guide sorts symptoms the way that runbook does.

**The response is a 401, or the token is reported invalid.** Three causes are named: the wrong OAuth flow, an expired token, or a scope mismatch.

**The behavior looks like a 404.** Either the endpoint path or version is wrong, or the resource ID is. There is a telling variant of this symptom: the resource is visible in the Zoom UI, yet the API returns not found. The runbook calls a mismatch in ID type or encoding a top cause here. Zoom has both a numeric Meeting ID and a Meeting UUID, so compare the value being sent with the kind the endpoint expects, and inspect its URL encoding.

**429 responses are spiking.** The decision tree points to a missing backoff or queue strategy. The runbook's minimal retry policy has three parts:

- Retry 429 and transient 5xx responses with exponential backoff and jitter.
- Respect retry headers when they are provided.
- Put high-volume endpoints behind queue or batch workers.

The same check covers pagination, so confirm that the client handles `next_page_token` where it applies.

**Authentication works, but the operation fails.** Hold off on debugging the endpoint. The runbook's advice is to look at scope and at resource ownership first.